Four prompting techniques on Claude Platform target output consistency. Grounding in retrieval ties Claude's answers to retrieved material. Constraining with examples shows the wanted output, which is more effective than abstract instructions. Prefilling supplies the start of the `Assistant` turn; Claude 4.6 and later models and Claude Mythos Preview do not support it. Specifying an exact format defines the layout with JSON, XML or a custom template. For JSON that follows a schema, the structured outputs feature is recommended instead, unless more flexibility is needed.